**Skipping the proxy and pasting images on Windows in Claude Code**

On August 26, 2025, Claude Code 1.0.93 met two unrelated needs. Windows users who had an image on the clipboard could paste it with a new shortcut, alt + v. Users working behind a proxy could have particular hostnames and IP addresses bypass it by specifying them in an environment variable, `NO_PROXY`.